A team that wants to produce prototypes, interactive microsites, or designs that match its brand can describe them to Claude in conversation instead of building them by hand. The product for this is Claude Design. Organizations on a Team or Enterprise plan have it switched on by default, and people on the Free, Pro, Max, and Ultra plans can use it too.